Developer, Limited Developer, Billing and Claude Code User are provisioning roles that belong to Claude Console, where Admin and User complete the set of six. Owner appears on the Claude side: a Team plan provisions members as Owner, Admin or User. A fourth choice, Custom, exists alongside those three on Claude Enterprise plans, whether the plan is seat-based or usage-based.